A parking-garage operator keeps two parallel Java mappers for Claude's instruction-folder responses, one for preview calls and one for regular calls, on the guess that the two return different data. The project is on Java SDK 2.59.0.

From that release, the Skills API's beta namespace, `client.beta().skills()`, no longer sends `skills-2025-10-02` and returns the same shapes as `client.skills()`. The difference lies in the type names: `BetaSkill`, `BetaSkillVersion`, `BetaDeletedSkill`, and `BetaDeletedSkillVersion`. PHP, from 0.45.0, names the two version types `SkillVersion` and `DeletedSkillVersion`.

The beta namespace is where beta names go for Agent Skills features that are in beta. Java passes them with `.addBeta()`. Other SDKs use `betas`, except C# and Go, which use `Betas`, and Rust, which uses `.add_beta()`. Earlier SDK releases still send the old header from the beta namespace and are typed to the beta shapes.